An agent's budget, approvals and tool settings do not reach Claude API calls that sandbox code makes with an API key or access token of the organization running the session. That gap rules out a tempting shortcut in Claude Managed Agents (beta). If code in a `limited` sandbox uses another organization's key, do not substitute a key or token from the session's organization; relocate the call itself.